**Read-only access in the Sentry triage quickstart**

The Sentry triage quickstart (`managed-agents/sentry` in anthropics/claude-quickstarts) keeps both its OAuth grant and its tool list read-only. On Sentry's approval screen, the user leaves only **Inspect Issues & Events** and **Seer** checked and unticks **Triage Issues** and **Manage Projects & Teams**. Independently of the grant, the Claude Managed Agent allowlists just four MCP tools:

- `search_issues`
- `search_events`
- `get_sentry_resource`
- `analyze_issue_with_seer`